No tool call appears when a user asks `claude-sonnet-5-5` "how do Notion databases work?", even though a Notion server is attached, and that is expected. The question is general knowledge about the service, so the model answers it directly. Changing the question to "what's in my Projects database?" does trigger the tool. Supported models behave this way with Model Context Protocol (MCP) servers attached through the MCP connector, a beta feature of Claude's Messages API.